Replacing a production OAuth app with a fresh one has a cost in signing in with Claude (beta): a returning user arrives under an identifier that the new app alone receives, and a duplicate account can result. The advice is to stay with one production app for the whole life of the integration. Behind this is the user identifier `sub`, which is different for the same person in each app.